**Custom tool definition for Claude Managed Agents, TypeScript SDK: which fields?**

Add an object to the `tools` array of `client.beta.agents.create`. It carries `type: "custom"`, a `name`, a `description`, an `input_schema` written in JSON Schema, and a `permission_policy`. This one declares a test runner with a single required string argument:

```typescript
const agent = await client.beta.agents.create({
  name: "Code Reviewer",
  model: "claude-opus-5-6",
  tools: [
    {
      type: "custom",
      name: "run_tests",
      description: "Run the test suite",
      input_schema: {
        type: "object",
        properties: {
          test_path: { type: "string", description: "Path to test file" },
        },
        required: ["test_path"],
      },
      permission_policy: { type: "auto" },
    },
  ],
});
```

Invocations show up on the session's event stream as `agent.custom_tool_use` events, whose `evaluated_permission` decides whether you run the call. Under the `auto` policy a call can pause for your approval. Answer `deny` when nobody is watching the run, and never answer `allow` to every paused call.